**What `createMeetingForUser` returns in the Zoom plugin**

`createMeetingForUser`, an example function in the Zoom plugin from Anthropic's knowledge-work-plugins repository, creates a meeting for a Zoom user and passes back eight fields from Zoom's response rather than the response itself. Those fields are `id`, `topic`, `start_time`, `join_url`, `start_url`, `password`, `host_id` and `host_email`, each copied from the response body under the same name:

```javascript
return {
  id: response.data.id,
  topic: response.data.topic,
  start_time: response.data.start_time,
  join_url: response.data.join_url,
  start_url: response.data.start_url,
  password: response.data.password,
  host_id: response.data.host_id,
  host_email: response.data.host_email
};
```